`IZoomVideoSDKRawDataPipe` is the raw data pipe for video and share in the Zoom Video SDK for Linux. Its companion, `IZoomVideoSDKRawDataPipeDelegate`, is the video/share raw data sink, a sink being the receiving end for data. Both classes appear under Raw Data Interfaces in the Linux API reference of the Zoom plugin, the partner-built Claude plugin in the anthropics/knowledge-work-plugins repository, and the two names differ only by the `Delegate` suffix.